Before releasing her first Claude Code plugin, which links to a recipe-publishing platform, freelance developer Sinead asks what is expected of her as its author when it comes to sign-in.

The plugin-dev toolkit's MCP authentication reference, in anthropics/claude-plugins-official, summarizes seven best practices for developers whose plugins use Model Context Protocol servers:

1. Prefer OAuth when the service supports it.
2. Use environment variables for tokens.
3. Document all required variables in the README.
4. Provide setup instructions with examples.
5. Never commit credentials.
6. Use HTTPS/WSS only.
7. Test authentication thoroughly.

If the platform offers OAuth, Sinead chooses it, since Claude Code handles that flow automatically for SSE and HTTP servers. Otherwise her header reads `"Authorization": "Bearer ${API_TOKEN}"`, and her README shows users how to export that variable.